**Q: Quick check: the listener gets registered before joining the session in the Zoom Video SDK for Windows, not after?**

Correct. The Zoom plugin for Claude states that `sdk->addListener(delegate)` must be called before `joinSession()`. The delegate is your implementation of `IZoomVideoSDKDelegate`, which holds callbacks such as `onSessionJoin()`. Whether the delegate is registered is one of the five checks in the plugin's diagnostic checklist for callbacks that don't fire, and its minimal example follows this order:

```cpp
sdk->initialize(params);
sdk->addListener(new TestDelegate());
sdk->joinSession(ctx);
```

Correct ordering is not enough by itself, since a Windows message loop must also run on the thread that calls `joinSession()`.